**Connector Request**

A Connector Request is an object in the Claude API's Connectors API, which is in beta for Claude Enterprise organizations only. It gathers the requests that an organization's members make, in claude.ai's connector directory, for a single connector. One exists for each directory connector that a current member has asked for. The object carries no ID of its own and is identified by `directory_connector.id`, the ID of the connector that was requested.